`allowedAdminConsoleOrgUUIDs`, a managed Claude Code setting available from v2.1.336, lists the Enterprise Admin Console organizations whose settings a machine accepts when a developer signs in. On v2.1.337 or later the list has a second job. Administrators should also add each claude.ai or Claude Console organization whose server-managed settings should apply in full on the machine. Being on or off the list doesn't limit logins to claude.ai or Claude Console.